**Where the pinned package has to be listed**

An MCP server started as `npx -y <package>@1.2.3` counts as lockfile-pinned for the Claude plugin directory only if the plugin's `package.json` lists that package at version 1.2.3. Giving the file itself the package's name is no substitute, a second listing elsewhere in the file is not allowed, and `overrides` and `resolutions` must be absent. For organizations with Verified status using this form, the one correct list is `dependencies`.